"Do I sign up for this myself, or does someone above me have to do it?" A junior vulnerability analyst at a federal agency put that question to his team lead after hearing that Anthropic's cybersecurity model could be used in their cloud environment.

For Claude Mythos 5.2 in AWS GovCloud (US), the application comes from the team's account owner or admin, who applies on behalf of the team. The channel is Anthropic's Cyber Verification Program. Anthropic set out this starting step on November 30, 2026, when it announced that eligible, verified U.S. public sector security teams could work with Claude Mythos 5.2 through Amazon Bedrock to find and fix vulnerabilities. The analyst's practical move was to identify who held the account owner or admin role and ask that person to submit the application for the team.